**The tunnel stack on a Compose host**

The tunnel stack is the set of containers that runs an MCP tunnel on your own machine. Installed with Docker Compose, it runs as hardened containers on a single host, for example a VM. Replicating the same configuration across multiple hosts provides availability. MCP tunnels on Claude Platform are in research preview, and trying them starts with an access request at https://claude.com/form/mcp-tunnels. Claude Enterprise has separate guidance for its MCP tunnels.